**Q: Loosely defined task in, endless deliberation out. Claude Fable 5. Prompt fix?**

Add this instruction, which is meant to stop Claude Fable 5 from overplanning when the task is ambiguous:

```text
When you have enough information to act, act. Do not re-derive facts already established in the conversation, re-litigate a decision the user has already made, or narrate options you will not pursue in user-facing messages. If you are weighing a choice, give a recommendation, not an exhaustive survey. This does not apply to thinking blocks.
```

It names three habits to drop: working out settled facts again, reopening decisions the user made, and describing paths the model won't take. It also asks for a recommendation when a choice is open. The final sentence exempts thinking blocks, so the model's reasoning is left outside the rule.